**Getting vulnerability results into the team's own tracker**

Fatima coordinates security work at a publishing house. Each Monday she retypes reported vulnerabilities into the company's tracking system, and she wants them to arrive some other way.

Claude Security, in beta for Enterprise plans, has three routes for exporting findings into a team's own tracking and notification systems. The Claude Security API can list and read projects and findings, using a personal access token created under Claude Security settings. The Claude Security connector (MCP) lets Claude and Claude Code list and read her projects and findings. Webhooks, also created under Claude Security settings, push new-finding events into systems such as Slack or Jira. Fatima can choose the API for a script that pulls findings, the connector for working through Claude, or a webhook for events that arrive as findings are added.